Tomás, a mobile developer, has a release-notes skill enabled on his claude.ai account, and its frontmatter (the YAML settings at the top of `SKILL.md`) includes an `allowed-tools` field. He wants to know whether Claude Code respects that field, given that the skill was downloaded and not written on his laptop.

It does. For a skill synced from claude.ai, Claude Code applies `allowed-tools` in terminal sessions, VS Code sessions, and Agent SDK sessions that run on his machine.

One exception depends on his employer. When an organization turns on the `allowManagedPermissionRulesOnly` setting, the synced skill's `allowed-tools` field has no effect. If Tomás finds that the field seems to be ignored on his work laptop, he should ask his administrator whether the organization has enabled `allowManagedPermissionRulesOnly` before he rewrites the skill on claude.ai.